A museum educator asks Claude to remove a moving graphic from a template slide. The file check passes, but she wants to be sure PowerPoint will not ask to repair the deck when she opens it in front of a class.

The pptx skill in Anthropic's anthropics/skills GitHub repository warns that a pass from its validation script, `validate.py`, is not proof of a valid file. The script does not catch everything PowerPoint repairs. For example, a chart element repeated past its limit passes.

Her case has a specific rule. A `.pptx` is a ZIP archive of XML files, and when an animated shape is deleted from a template slide, the slide's `<p:timing>` element must be deleted too. The slide's animations go with that element. If `<p:timing>` is left in place, PowerPoint offers to repair the deck.